A community radio station schedules its playlists with an agent launched from a terminal command on the studio computer. A volunteer is halfway through a shell wrapper that traps stop signals and tries to tidy up any half-finished job.

That wrapper is unnecessary. The station runs a self-hosted worker for Claude Managed Agents (beta) through the `ant` CLI, and the CLI handles SIGTERM and SIGINT itself. On either signal it cancels any in-flight tool call, posts that call's error result, and marks the work item (the queued job for the session) `stopped`.

The volunteer still has one duty: send SIGTERM and give the worker time to finish before any hard kill, since a killed process runs no teardown. The built-in handling belongs to the CLI only. An SDK `EnvironmentWorker` installs no signal handlers and must be canceled by your code.